**Timeline: Michele Catasta, Replit and Claude**

This sequence follows the profile of Michele Catasta, Replit's President & Head of AI, on Anthropic's Problem Solvers page.

**At age 16.** Catasta set out to make software open to everyone.

**A decade of research.** He trained state-of-the-art models at Stanford and Google, with that same goal in view.

**Joining Replit.** Catasta then came to Replit, which Anthropic describes as a place where anyone can take an idea and build it in natural language. No coding experience is required.

**Early 2024.** Replit chose Claude, and the reason was its coding capabilities.

**After the choice.** What began as a model selection evolved into a partnership, which works in three stages:

1. Anthropic brings Replit in on early research previews.
2. Replit builds against what is coming.
3. When a new model ships, Replit ships the same day.

**At the time of the profile.** Anthropic reported that Replit had over 50 million users, many of them discovering for the first time that they have permission to build.

Catasta links his original goal to the model that Replit runs on. He said that "to remove the barrier of entry to coding, the model makes the difference," and his judgment was that Anthropic "continues to have the best coding models on the market." That is the opinion of a Replit executive about Anthropic's coding models in general, with no particular version named.